**Two Asana AI leaders on working with Anthropic and Claude**

Anthropic's customer story on Asana, the work management platform, quotes two of the company's AI leaders. Their remarks cover the choice of partner, the way teams should adopt AI, and the pace of building.

**Paige Costello, Head of Product for AI.** Costello spoke to alignment between the companies: "Asana and Anthropic have pursued the same goals since the beginning." The remark accompanies the account of Asana's search for an LLM provider, which had to deliver cutting-edge technology while sharing Asana's commitment to ethics, transparency and trust. Anthropic became that partner.

**Eric Pelz, Head of Technology for AI, on adoption.** Pelz held that AI is adopted most effectively in the context of a team's existing work and processes. "Rather than redefining how you work from first principles, you can build on top of how you already collaborate, utilizing AI to remove bottlenecks, add helpful insights, or even preemptively escalate to get support," he said.

Context of this kind is what Asana's Work Graph® holds. It is a data model that captures work-related relationships, context and information across a whole organization, and the story says its structure lets AI access the context needed to surface reliable, accurate insights.

**Pelz on speed.** He also said that work Asana thought would require years of engineering effort was being done "in just a few weeks with a small team," and that this has catalyzed how fast Asana can build features to help its customers.